**Q: Any downside to running Brand Voice discovery with a single connected platform?**

There is: the results carry lower confidence scores. When only one platform is connected, the `/brand-voice:discover-brand` command in Tribe AI's Brand Voice plugin for Claude Cowork tells Claude to give this warning: "Discovery works best with 2+ platforms for cross-source validation. Results from a single platform will have lower confidence scores." A separate check also applies. If that one platform is supplementary (Slack, Gong, Granola or Figma) rather than a document platform, the command tells Claude to stop and ask you to connect document storage first.